**Altering or refusing settings reads in Claude Code**

Suppose your mod needs to alter the settings Claude Code ends up using, alter what another mod gets back when it asks for settings, or block such a request outright. The event to handle for all three is `settings.read`. A hook here means an event handler that Claude Code runs when the named event happens. Don't assume the handler always fires: for mods you install or load with `--plugin-dir`, the built-in guard is able to skip it on managed machines and on Team or Enterprise logins.